The ticket-deflector skill's refund-denial example, in Anthropic's Small Business plugin, shows what to do when the owner adds a contingent promise while approving a draft. The sample owner replies, "Good. Send it, and if the claim gets denied I'll eat the repair cost." The second half is a new commitment, and it stays out of the customer email. It is recorded in the HubSpot notes on the customer's contact, so it is there if the warranty claim is denied.